# Cheat sheet: command prefixes for self-hosted Claude Managed Agents in automation

Use this sheet when something other than a person at a terminal, such as a coding agent, operates the Docker Compose development stack of self-hosted Claude Managed Agents.

**Every `docker compose` command: strip the Anthropic variables.**

```bash
env -u ANTHROPIC_BASE_URL -u ANTHROPIC_API_KEY -u ANTHROPIC_AUTH_TOKEN \
  docker compose up --build -d
```

The `env -u` prefix stops the shell's own values from reaching the server. The danger is concrete: when `docker compose up` runs where those variables point at the self-hosted server, Compose hands them over, and the server calls itself rather than the Claude API.

**Every `ant` command: add two variables.** The `ant` CLI talks to the hosted service unless `ANTHROPIC_BASE_URL` and `ANTHROPIC_API_KEY` direct it to your server. A shell that forgets variables between commands needs both again each time:

```bash
ANTHROPIC_BASE_URL=http://127.0.0.1:8400 \
ANTHROPIC_API_KEY=$(grep '^CMA_SERVER__API_KEY=' .env | cut -d= -f2) \
  ant apply --yes quickstart-agent.md
```

Here `quickstart-agent.md` is an agent definition file, and the key is the server API key from `.env`.

**Chatting without an interactive terminal.** `ant beta:sessions connect` requires one. The substitute is a pair of commands: `ant beta:sessions:events send` delivers the message, and `ant beta:sessions:events list` shows the reply.

**After setting up the console on the server.** The self-hosted server has a console in which sessions can be opened. An agent sets it up only if the person asks. From that setup onward, Compose uses two files, and a shell that drops variables needs the setting in front of each command:

```bash
COMPOSE_FILE=docker-compose.yml:docker-compose.oidc.yml \
  env -u ANTHROPIC_BASE_URL -u ANTHROPIC_API_KEY -u ANTHROPIC_AUTH_TOKEN \
  docker compose logs -f cma-server
```